Saved Terraform plans would contain Claude API keys and tokens that are placed in the provider's configuration. To keep those secrets out of plan files, supply the credential to the Anthropic Terraform provider (`anthropics/anthropic`, beta) another way: an `ant auth login` sign-in at a terminal, or a Workload Identity Federation profile in a pipeline. Even when an API key is the only workable credential, it should never be written into the `provider "anthropic"` block.